Customers may reply to just a few of the questions sent to them, or issue a revised RFQ while quoting is under way. Neither event starts a duplicate run. Partial answers lead to a re-score on whatever came in, with the remaining questions kept open; "Partial is normal" is the wording used. A revised RFQ replaces the original, and work picks up against the new version. This behavior is specified by rfq-to-quote, a skill in the Claude for Manufacturing plugin.